**monday vibe: what is it?**

monday vibe is the app builder in monday, the AI workspace listed as "Powered by Claude" in the Claude Marketplace. It takes a customer's ideas and turns them into live, working apps that run on that customer's data. The listing's exact wording is "monday vibe turns your ideas into live, working apps on your data." As for scope and speed, the listing claims you can "Build any business app in minutes." Both "any business app" and "in minutes" are the listing's own claims about the product.